A download URL for the offline installer of Claude Desktop on third-party (3P) fails with HTTP 404 when the installer for the version it serves is not yet available. It doesn't fall back to an older installer. This can happen just after a new version appears in the redirect's `Location` header, so keep the installer you last downloaded and retry later. On Linux, some versions might have no offline installer, and the download then works again with the next version.